A language-learning app needs each new lesson translated into Spanish, German and Japanese. Its developer has defined one translator agent and is about to clone the definition twice more, believing that three parallel jobs need three separate agents.

In a Claude Managed Agents (beta) multiagent session, cloning is unnecessary. The agent on the primary thread, which is the session-level stream, can call multiple copies of a single subagent. Doing so creates multiple threads that are all associated with one `agent`. Here the three languages would become three session threads tied to the same translator.

This affects the app's monitoring code: the agent alone doesn't identify a thread, since several threads can share it, so use the thread's ID to target one copy. Each copy's thread is also a child thread, and a session can have at most 25 child threads at a time.